Four customers gave Anthropic a look inside their early access period with Claude Opus 4.6: Harvey, bolt.new, Shopify and Lovable. Early access here means the days before public launch when selected customers work with a pre-production model. Their accounts of how they tested the model were gathered in an article that Anthropic published on February 9, 2026, under the title "Behind the model launch: What customers discovered testing Claude Opus 4.6 early."